**Misuse is confirmed, but the label is unclear**

Someone abused a gardening-advice assistant, and after reading the messages Anthropic flagged, the team agreed it was real misuse. None of the categories seemed to describe it, so the developer considered sending `undetermined`.

The Safety Cases API, a beta part of the Compliance API, would reject that. When answering a Safety Case (Anthropic's notice of flagged messages) with `determination` set to `violation`, `policy_categories` must hold one to four categories that the team confirmed, such as `cyber`. When no category fits, the value is `other`. Both `benign` and `undetermined` return a 400 error.

Using the Python SDK on Claude Platform with a Console Admin API key:

```python
client = anthropic.Anthropic(api_key=os.environ["ANTHROPIC_ADMIN_KEY"])

case = client.beta.compliance.review.cases.respond(
    "rvc_01Hq3Zt8KpWv5NcR2yLbXs7D",
    determination="violation",
    policy_categories=["other"],
)
```

Once accepted, the response closes the case and can't be edited.